A checklist is taking shape at a company that makes hotel housekeeping software. Its C# service asks Claude to turn guest notes into task lists, and the developer wants to write down exactly what to look for when the `Anthropic` NuGet package's middle version number goes up.

The Anthropic C# SDK generally follows SemVer conventions, and it names two kinds of backward-incompatible change that may still be released in a minor version:

1. Changes to library internals that are technically public but not intended or documented for external use.
2. Changes that aren't expected to impact the vast majority of users in practice.

That yields two checklist questions. Does the service touch any SDK member that is reachable but undocumented? Does it use the SDK in an uncommon way? A yes to either one calls for testing that code before the minor update is accepted.